A maintenance planner's plant has not linked its maintenance software to anything. She fears the morning report will show a blank where open repair jobs belong, and that the meeting will assume nothing is under repair.

The `daily-production-report` skill in Anthropic's Claude for Manufacturing plugin reads maintenance work orders in progress through a CMMS connector, a link to the maintenance system, with Limble as the worked example. If Limble isn't included or no CMMS connector is live, the skill calls the degradation minor: the report loses its "maintenance work orders in progress" line.

Claude is told to replace that line from the maintenance export where one exists, or to omit it and say so. A silently empty section is ruled out because it reads as "no open maintenance" rather than "we could not see it."